**Briefing: the webinar "Maximizing Value from Claude Code"**

"Maximizing Value from Claude Code" is an Anthropic webinar that is available on demand. Its featured speaker is Lydia Hallie, Member of Technical Staff at Anthropic. The webinar starts from one claim: the same completed task can cost two very different amounts depending on how Claude Code is being used.

To explain that gap, the webinar walks through where the tokens of a Claude Code session actually go. Tokens are the units in which a session's usage is counted and priced. The walkthrough covers three things:

- what decides the price of a token,
- what decides how many tokens are sent,
- the handful of habits and settings that separate an efficient session from a wasteful one.

Among the settings are the model and the effort level, which the webinar treats as two dials with a simple heuristic for each. When the model didn't know enough, the answer is a larger model. When it didn't try hard enough, the answer is higher effort.

Among the habits is the handling of long sessions. The webinar teaches when to use three Claude Code commands, `/clear`, `/compact` and `/rewind`, with the aim that a user is never paying to re-send a task that is already finished.